**Using Claude once without it returning in that document**

A copy editor handles dozens of Word manuscripts and asks Claude one quick question in each. She doesn't want every manuscript to launch the Claude pane from then on.

The control she needs in Claude for M365 is **In files where you've opened Claude**, under **Auto-open Claude** in the add-in's settings. It governs files that have no value yet for `Office.AutoShowTaskpaneWithDocument`, the document setting that asks Office to open the pane, and it acts when the chat first opens in such a file. With the switch on, the add-in stores `true` and the per-file **In this file** switch starts on. With it off, the value is left unset and **In this file** starts off, although the add-in still writes `claude.fileId`, a random identifier for recognizing the file.

Manuscripts that already hold a value keep it regardless. For those she turns off **In this file** and saves.